`client.Messages.Batches.New` and `client.Messages.Batches.Get` are the Anthropic Go SDK methods that create and retrieve a message batch. `New` accepts an `anthropic.MessageBatchNewParams` value and sends POST /v1/messages/batches. `Get` accepts the batch ID as a string plus an `anthropic.MessageBatchGetParams` value and sends GET /v1/messages/batches/{message_batch_id}. The two have the same return type, `(*anthropic.MessageBatch, error)`.

```go
// Signatures
client.Messages.Batches.New(ctx context.Context, params anthropic.MessageBatchNewParams) (*anthropic.MessageBatch, error)
client.Messages.Batches.Get(ctx context.Context, messageBatchID string, query anthropic.MessageBatchGetParams) (*anthropic.MessageBatch, error)
```